**Q: My main Claude Code conversation runs Fable. Does the built-in Explore subagent run Fable too? A colleague on Amazon Bedrock says yes, but I'm on a Claude subscription.**

You two get different results. Explore, the built-in codebase search subagent, normally uses the parent conversation's model, but when the parent runs Fable, the outcome depends on how you connect.

With a Claude subscription, an Anthropic Console account, or an LLM gateway reached through `ANTHROPIC_BASE_URL`, Explore runs on the Opus model that the `opus` alias resolves to. That's your case.

On Amazon Bedrock, Google Cloud's Agent Platform, Microsoft Foundry, Claude Platform on AWS, or a Claude apps gateway, Explore stays on Fable, which matches your colleague's setup.